An HR systems analyst has been told to review a vendor that tests applicants through simulated work, and before the demo she wants to understand what the product is built from: how a scenario gets made, and how a candidate's performance becomes something a manager can compare.

Skillfully's job simulation platform, which runs on Claude, has two core components. The first is a backend where customizable simulations are designed and deployed, so a scenario can be shaped to a role and put in front of candidates. The second is an assessment engine. It evaluates how a candidate behaves during the simulation and produces proficiency scores, which Skillfully describes as objective. The backend answers her question about how scenarios get made, and the assessment engine answers how performance becomes a score.